A deal multiple written as a bare number does not show whether it was measured against revenue or against EBITDA. When Claude fills in an M&A transaction table for Anthropic's Market Researcher agent plugin, it is instructed to name the methodology alongside the number, as either "X.Xx EV/Revenue" or "X.Xx EV/EBITDA". That rule sits directly under the table template in the competitive-analysis skill's schemas reference, in the GitHub repository anthropics/financial-services.